# Questions and answers on spelling Zoom granular scopes

These answers follow the granular scopes reference in the Zoom plugin for Claude, published in Anthropic's knowledge-work-plugins repository. That reference maps Zoom API endpoints to granular OAuth scopes, and it lists each scope mentioned here with an `:admin` variant as well.

**Which prefix do Zoom Mail scopes carry?**
They start with `email:`, as in `email:read:draft` and `email:write:send_msg`. Scopes for Zoom Events tickets and Video On-Demand (VOD) start with `zoom_events:`.

**Is it `vod_registration` or `vod_registrations`?**
Both forms exist. The VOD channel registration endpoint has the singular `zoom_events:write:vod_registration`, while List VOD Registration has the plural `zoom_events:read:vod_registrations`. Registration questions are fetched under `zoom_events:read:vod_registration_questions` and changed under `zoom_events:update:vod_registration_questions`.

**Does deleting one video from a VOD channel use a singular name?**
No. Delete VOD channel video is mapped to `zoom_events:delete:vod_channel_videos`, which matches the plural in `zoom_events:write:vod_channel_videos` for adding videos. Listing a channel's videos adds a `list_` part: `zoom_events:read:list_vod_channel_videos`.

**Do all removals use `delete` as the action?**
Not in Zoom Mail. Batch deletion of emails is `email:write:batch_delete_msgs`, and moving an email to the TRASH folder is `email:write:trash_msg`. The related endpoints are `write` scopes too, with `email:write:untrash_msg` for taking an email out of TRASH and `email:write:batch_modify_msgs` for batch modification.

**How is the vacation response setting named?**
The word `setting` comes first. Getting the mailbox's vacation response setting uses `email:read:setting_vacation`, and updating it uses `email:update:setting_vacation`.